Contractors using a building-permit lookup tool see a live line about each record it checks. The tool's developer tries different Claude models from month to month and has been guessing by name which ones can feed that line.

The line relies on progress updates, the notes Claude writes between tool calls, which the Messages API shows with `thinking.display: "updates"` and the `thinking-display-updates-2026-08-18` beta. Nine models support this beta feature, so an explicit set in Python replaces the guesswork:

```python
UPDATE_MODELS = {
    "claude-sonnet-5-5", "claude-sonnet-5-6",
    "claude-opus-5-5", "claude-opus-5-6",
    "claude-fable-5", "claude-fable-5-1", "claude-fable-5-2",
    "claude-mythos-5-1", "claude-mythos-5-2",
}
```

That is two Sonnet models, two Opus models, three Fable models and two Mythos models. `claude-opus-5-6` is Claude Opus 5.6, and `claude-fable-5-2` is Claude Fable 5.2. The permit tool can check its configured model ID against this set before it adds the display setting and the beta.